**Forum answer: what does the Claude TypeScript SDK change in my Zod schema?**

> I use Zod schemas for structured outputs (JSON outputs and strict tools) on Claude Sonnet 5.6. My length limits work, my `z.record()` field is always empty, and one strict tool gets a 400. Why three different results?

Each result has its own cause.

**The length limits work because the SDK enforces them.** Claude structured outputs don't support constraints such as `minLength` and `maxLength`. For a Zod schema, the TypeScript SDK removes unsupported constraints from what it sends to the API and validates them client-side. The Python SDK does the same for Pydantic models. A raw schema placed in `output_config` is sent unchanged and gets none of this help.

**The record is empty because it was sent without keys.** The SDK transmits a dictionary field such as `z.record()` (or `dict[str, float]` in Python) as an object that has no keys. It returns as `{}`, and no error tells you so. List the keys in the schema, or use an array of `{key, value}` items.

**The 400 probably comes from a keyword outside JSON Schema.** Claude Sonnet 5.6 and Claude Opus 5.6 reject such keywords, for example a custom `x-order`. Zod's `.meta()` can add them, as can Pydantic's `json_schema_extra` or an MCP server's schema. The SDKs leave them in strict tools (those with `strict: true`) and in raw schemas, so remove them yourself.

For the response side, prefer `client.messages.parse()` to a direct `messages.create()` call, since it validates the response against your schema automatically. It accepts `output_format` as a convenience, while the canonical API-level parameter is `output_config.format`.